**Picking up interrupted work in Claude Code**

Anthropic's changelog post of December 12, 2026, titled "Also shipped this week: December 7–11", had two themes. Developers could now pick up where they left off in Claude Code, and admins received new controls for Claude Code and for Claude Desktop on third-party (3P).

The first developer change concerns cleared conversations. A person who clears a coding conversation in the Claude desktop app by mistake can undo that action and get the conversation back. The undo still works after the app has been restarted.

Workflows are the subject of the second change. A workflow is the feature that lets Claude Code divide a big job among many agents. When a workflow fails, or when the user stops it, the user can press `p` in `/workflows` to pick it back up instead of starting over.

For admins, the Claude Code change from that week involves the sandbox, which limits the files and websites that Claude's commands can reach. There is a list of commands that run outside the sandbox, and admins can now keep people from adding to it.

The two developer features apply in different situations. Undo restores a coding conversation in the desktop app, while the `p` key resumes a multi-agent workflow that failed or was stopped.